Changing an existing mailbox label in Zoom Mail comes down to one OAuth scope, `email:update:label`, whether the call is the update endpoint or the patch endpoint. A new label is created under `email:write:label` and an existing one is removed under `email:delete:label`. For reads, `email:read:label` gets a specified label and `email:read:list_labels` lists them. Every scope here has an `:admin` variant too. These entries form the Labels table of `granular-scopes.md`, the granular scopes reference of the Zoom plugin in Anthropic's knowledge-work-plugins repository.